Noor is designing error banners for a plugin manager in a research tool built on the TypeScript Agent SDK. Her first draft throws an exception whenever a failure category isn't one she has coded for.

Load failures arrive in `plugin_errors` on `SDKSystemMessage`, the initialization message, which declares the array in Agent SDK v0.3.283 or later. Each entry has `plugin` (the failing plugin's ID, or a positional tag such as `inline[0]`), `type` (an error category), `message` (display text describing the failure) and an optional `path`. The `type` values form an open set, with examples such as `path-not-found` and `manifest-validation-error`. An unrecognized value should be treated as a generic failure, so Noor replaces the throw with a default branch:

```typescript
for (const err of message.plugin_errors ?? []) {
  switch (err.type) {
    case "path-not-found":
      console.error("Check the path:", err.message);
      break;
    case "manifest-validation-error":
      console.error("Fix the manifest:", err.message);
      break;
    default:
      console.error("Plugin failed:", err.plugin, err.message);
  }
}
```